# Code review: a deploy script for a Claude Enterprise MCP tunnel

**The pull request.** It removes one route and edits the egress policy, which is one of the chart's `networkPolicy` values, in the `values.yaml` of an MCP tunnel that runs on Kubernetes. The proposed deploy command is:

```bash
helm upgrade mcp-tunnel \
  oci://us-docker.pkg.dev/anthropic-public-registry/charts/tunnel:<chart-version>@<chart-digest> \
  -n mcp-tunnel \
  --reuse-values
```

**Comment 1: replace `--reuse-values`.** Part of this change is a deletion, and that flag can leave the deleted route in place. Hand Helm the whole edited file instead, and keep the chart version and digest that we recorded:

```bash
helm upgrade mcp-tunnel \
  oci://us-docker.pkg.dev/anthropic-public-registry/charts/tunnel:<chart-version>@<chart-digest> \
  -n mcp-tunnel \
  -f values.yaml
```

**Comment 2: check the egress edit before anyone runs this.** The description says that a bad rule will show up in the rollout check while the existing pods carry on. Network policy values don't work that way. On Kubernetes, a change to the egress policy or to any other `networkPolicy` value reaches the running pods immediately. If the new rule is wrong, those pods lose their connections before a rollout check has run. Please review the rule first and note that review in the pull request.

**Comment 3: add a test at the end.** The plan stops when Helm returns. After the change is applied, test the tunnel with a tool call, and list that step in the plan.

**Verdict:** changes requested on all three points.